A retail company's sales and finance teams both use Claude, but the head of IT doesn't want every app connection handed to everyone with the same reach. Sales should get the customer tool, and finance should get it with fewer abilities.

Enterprise-managed auth, on Claude's Team and Enterprise plans, puts these decisions with admins. They decide which connectors are enabled, which groups or roles get them, and at what access level. They also choose which permissions Claude can request when members connect, and can narrow those for individual roles. During Managed authorization setup under Organization settings > Connectors, she selects both teams' custom roles on the Roles step and sets permissions on the Scopes step. Those permissions apply to every selected role, so she narrows finance's on that role's Connectors tab.